# How to shortlist Claude models for an overnight tagging job

Suppose a backlog of support tickets must be tagged by morning, totaling 40 million input tokens and 4 million output tokens.

**1. Pick the processing route.** Nobody is waiting on individual answers, so use the Batch API. It runs large volumes asynchronously with 50 percent off both input and output tokens. Fast mode, the premium speed option, is not available with it.

**2. Price each candidate.** The totals assume identical token counts on every model.

| Model | Batch rate per million tokens | Job cost |
| --- | --- | --- |
| Claude Fable 5.2, Mythos 5.2 | $4 / $20 | $240 |
| Claude Fable 5.1, 5, Mythos 5.1, 5 | $5 / $25 | $300 |
| Claude Sonnet 5.6, 5.5, 5 | $1 / $5 | $60 |
| Claude Sonnet 4.6, 4.5, 4 | $1.50 / $7.50 | $90 |
| Claude Haiku 4.5 | $0.50 / $2.50 | $30 |
| Claude Haiku 5.5, prompts up to 100,000 tokens | $0.05 / $0.25 | $3 |
| Claude Haiku 5.5, prompts over 100,000 tokens | $0.25 / $1.25 | $15 |

**3. Remove models you cannot reach.** Mythos models are open only to organizations verified through an Anthropic program such as the Cyber Verification Program, after applying to the one covering their use case. Sonnet 4.5 is retired except on Amazon Bedrock's `bedrock-runtime`, and Sonnet 4 except on Claude Models on Google Cloud (Google managed).

**4. Look for repeated content.** If every request carries the same long tagging instructions as a system prompt, consider prompt caching. The API then reads that portion from cache at a fraction of the standard input price instead of reprocessing it. The read price depends on the model.